An `encryption` entry in `error.details.failed_checks` points to a changed default key on a Google Cloud Storage bucket used for Enterprise Frontier Safeguards (beta). It arrives in a 400 error from the Admin API attach request, the call that sets a workspace to use your bucket, with `error.details.error_code` equal to `storage_verification_failed`. Together these values tell you that the bucket's current default key differs from the one it had when it was activated.